To follow a workflow run from creation to finish in the Claude Managed Agents beta, an application reads the session's stream, provided the agent has dynamic workflows enabled. Creation shows up as `workflow_run.created`. Status changes appear as `workflow_run.status_running`, `workflow_run.status_idle` and `workflow_run.status_ended`. Errors and refused starts come through `workflow_run.error`, and movement between phases through `workflow_run.phase_started` and `workflow_run.phase_ended`. All seven carry `workflow_run_id` (`workflowRunId` in Java, `workflowRunID` in PHP, `WorkflowRunID` in C# and Go). Together they form the `workflow_run.*` event family.